# Review Comments on a Team's Claude Code Setup Proposal

A teammate drafted a plan for configuring Claude Code in a shared repository. These are the reviewer's comments on four of its lines.

**"Remove most of our skills, because all their text loads at startup."**
The premise is wrong. Skills in Claude Code load on demand. At session start Claude sees only their descriptions, and the full content of a skill enters the context window when that skill is used. Run `/context` to check what takes up space before deleting anything.

**"Leave the skills we trigger by hand as they are."**
Their descriptions still load at the start of each session. For the ones we wrote, set this and the description stays out of context until we need the skill:

```text
disable-model-invocation: true
```

For skills written by other people, use `skillOverrides` in settings, which does the same thing.

**"Approve the test command whenever Claude asks."**
Repeated approval is avoidable. Specific trusted commands, such as `npm test` and `git status`, can be allowed in `.claude/settings.json` so that Claude doesn't ask every time. Please say which scope you intend, since settings range from organization-wide policies to personal preferences.

**"Write CLAUDE.md from scratch and document manual install checks."**
Two built-in commands cover this. `/init` generates a starter CLAUDE.md, the file of persistent project instructions. `/doctor` performs a setup checkup that finds installation and configuration issues and can fix them. New teammates can also put usage questions to Claude Code itself, such as "how do I set up hooks?", and Claude will explain.